**I have a couple of specialist agents already built in Claude Managed Agents. How do I list them as subagents of another agent, and can that agent list itself?**

Use `predefined_agents`, an optional list of up to 20 entries. In the Managed Agents beta, both `subagents` and `workflows` accept it when they are enabled inside a `multiagent_20261001` configuration. An entry takes one of three forms: a plain agent ID string, an object `{type: "agent", id, version?}` whose version is optional, or `{type: "self"}`, which covers your second question.

```json
{
  "multiagent": {
    "type": "multiagent_20261001",
    "subagents": {
      "type": "enabled",
      "predefined_agents": [
        "agent_abc123",
        { "type": "agent", "id": "agent_def456", "version": 4 },
        { "type": "self" }
      ]
    }
  }
}
```